**I saw that J.Crew has some AI styling feature on the way or already out. What's it called, and what makes it different from regular online shopping?**

It is called Style Advisor, and it uses Claude. J.Crew's Style Advisor offers a more personalized way to shop online, and the main difference lies in what the shopper is offered: complete looks instead of individual products. Anthropic describes Style Advisor as new in a customer story titled "J.Crew brings its signature approach to styling to life with Claude," which appears among its retail and consumer goods resources on the Claude Resources page.